**Short jobs give us plenty of status lines from Claude Sonnet 5.6, but our big refactoring runs with dozens of tool calls give far fewer per step. Did we misconfigure something?**

Probably not, since this matches known behavior. Progress updates, the brief notes written between tool calls for whoever is watching the agent, thin out under two conditions on supported models such as Claude Sonnet 5.6: long chains of tool calls, and higher effort settings. A long refactor meets the first condition, and if you run it at high effort it meets both.

The display setting itself, `thinking.display` set to `"updates"` with the `thinking-display-updates-2026-08-18` beta on the Messages API, is evidently working, because short jobs show notes. To get more on the long runs, say in the system prompt when you want updates.